After a long chat with Claude about pruning fruit trees, orchard keeper Wen wants to judge how well Claude worked with him, separately from whether the advice was right. He corrected it twice and asked it to focus on pears.

This calls for Performance Discernment, the AI Fluency skill of evaluating how an AI behaved during the interaction itself. Claude Academy's AI Fluency Framework Foundations course suggests these questions for Claude's responses:

- Was Claude attentive to your specific question and responsive to feedback and direction?
- Is terminology used appropriately for the topic?
- How do the tone and style affect the clarity of the explanation?

Wen scrolls back to see whether his corrections were picked up and the focus stayed on pears. He then checks the horticultural terms and considers whether the writing style made the steps easier or harder to follow.